**What do the type and ID values of an RBAC group member look like?**

*Question:* I'm building test fixtures for the Claude API's RBAC group members call. I guessed that each member has `type` set to `"user"`. What do realistic values look like?

*Answer:* The guess doesn't match Anthropic's example response for the beta List RBAC Group Members endpoint, where a member's `type` is `"rbac_group_member"`. In that example the group ID begins with `rbac_group_` and the user ID begins with `user_`:

```json
{
  "rbac_group_id": "rbac_group_012rppKaSVsmTo6NqRDXQXNF",
  "type": "rbac_group_member",
  "user_id": "user_01WxYzAbCdEfGhJkMnPqRsTu"
}
```

The snippet shows three of the example member's fields, and the full object also has `created_at` and `email`. Live calls need a Claude Enterprise organization, since the RBAC Groups API is available to those organizations only.